**Removing ANTHROPIC_API_KEY permanently on Windows**

`ANTHROPIC_API_KEY` is removed permanently on Windows by deleting the variable from the System Environment Variables settings. This matters for Claude Code, which prioritizes a key in that variable over an authenticated subscription and bills the key's API account at pay-as-you-go rates. The terminal should be restarted after the deletion, since skipping a restart after changing environment variables is a common mistake.